A `compliance_review_notice` object is one Safety Notice from Anthropic in the beta Safety Cases API (Compliance API). Its other fields are `id`, `organization_id`, `case_ids`, `kind`, `created_at`, `message`, and `respond_by`. This excerpt shows four of them:

```json
{
  "id": "rvn_01Jt5Yw2MnQx8VbK4zRcHd6F",
  "case_ids": ["rvc_01Hq3Zt8KpWv5NcR2yLbXs7D"],
  "kind": { "type": "response_requested" },
  "respond_by": "2026-11-30T18:42:07Z"
}
```

A notice without a deadline has `respond_by` set to `null`. A Safety Notice file keeps the same fields, drops `type` and `organization_id`, and adds `schema_version`.